**A conversation about switching a model name to Claude Opus 5.6**

Two engineers at a company with legacy zero data retention (Legacy ZDR) on the Claude API are looking at a service that uses citations.

**Ines:** Citations are rated "Yes" for ZDR. Can I point the service at Claude Opus 5.6 and call it done?

**Tomasz:** Not yet. "Yes" is full eligibility for the feature, but Claude Opus 5.6 is a Covered Model, the kind that needs 30-day retention by default. For those models, a Legacy ZDR "Yes" counts only if we qualify to use the model under Legacy ZDR. Having the arrangement doesn't settle that.

**Ines:** Who settles it?

**Tomasz:** There are four cases, and we take the first one that describes us: a platform offering Claude to its own customers, a cloud provider user, an organization with an Anthropic account team, and an organization without one. The first three ask the account team.

**Ines:** This is an internal tool, we call the Claude API directly, and we have no account team.

**Tomasz:** Then we're the fourth case. We apply in the Verification Portal, unless we already qualify for Enterprise Frontier Safeguards (EFS), and we don't.

**Ines:** Are we covered once the application is in?

**Tomasz:** Only once Anthropic approves it, and approval isn't guaranteed.

**Ines:** Does the answer then apply to every request we make?

**Tomasz:** No. These rules don't govern requests that use EFS or apps that use App Attest. Eligibility also might not reach requests made under the Cyber Verification Program, which has its own rules for Legacy ZDR.